**Someone told me the Orion plugin for Claude has Redtail tools for adding records, not only for looking things up. True?**

Judging by the tool names in Orion's marketplace listing, yes. Redtail is Orion's CRM, and the plugin lists ten tools for it:

```
redtail_add_activity
redtail_add_opportunity
redtail_create_note
redtail_get_activity
redtail_get_contact
redtail_search_activities
redtail_search_contacts
redtail_search_opportunities
redtail_list_activity_reference_data
redtail_list_opportunity_reference_data
```

Three are named for adding or creating something: an activity, an opportunity and a note. Two get an activity or a contact, three search activities, contacts or opportunities, and two list reference data for activities and opportunities. Orion states that the plugin respects your existing Orion and Redtail permissions.